# Code review: TypeScript types for MCP tool schemas

The change under review adds TypeScript types for two fields of a Model Context Protocol (MCP) tool: `inputSchema`, which describes arguments, and `outputSchema`, which describes output. The submitted code reads:

```typescript
inputSchema: {
  type: "object";
  properties?: { [key: string]: object };
  required?: string[];
};
outputSchema?: {
  type: "object";
  properties?: { [key: string]: object };
  required?: string[];
};
```

**Comment 1: these are the older definitions.** They match MCP as it stood before SEP-2106. Under those rules an input schema held only `type`, `properties` and `required`, so `anyOf`, `oneOf` and `allOf` had no place in it, and an output schema was confined to an object with the same two optional fields.

**Comment 2: update `inputSchema`.** SEP-2106 adds an optional `$schema` string and replaces the named fields with an open index signature, while `type: "object"` remains:

```typescript
inputSchema: {
  $schema?: string;
  type: "object";
  [key: string]: unknown;
};
```

**Comment 3: update `outputSchema`, but do not copy the input type.** The field stays optional, and the `type: "object"` line is dropped:

```typescript
outputSchema?: {
  $schema?: string;
  [key: string]: unknown;
};
```

**Comment 4: cite the right authority in the commit message.** SEP-2106, "Tools `inputSchema` & `outputSchema` Conform to JSON Schema 2020-12", is a Standards Track proposal dated 2026-01-06 with Final status. It explains where these two definitions came from, but it is preserved as a record of the accepted design and shows nothing that changed later. Before merging, compare the types with the current MCP specification and its changelog, which hold the authoritative requirements.